**Incident review: harmless calls labelled dangerous in a Claude Managed Agents dashboard**

*What users saw.* An internal reporting app built on Claude Managed Agents ran its tools under the `auto` permission policy, where the server evaluates each call. One afternoon the app flagged ordinary file reads as dangerous and printed the word `indeterminate` next to each.

*Cause.* The client assumed that every `auto` denial resembled the one it had been built against:

```json
{
  "type": "agent.tool_use",
  "id": "sevt_01pqr...",
  "name": "bash",
  "input": { "command": "rm -rf /workspace/reports" },
  "evaluated_permission": "deny",
  "evaluation": {
    "type": "auto",
    "evaluated_permission": { "type": "deny", "reason_code": "high_risk" }
  },
  "processed_at": "2026-03-25T14:05:12Z"
}
```

Here `high_risk` says that the server evaluated the command as high-risk and refused it. The afternoon's events also had top-level `"deny"`, but their `evaluation` was different:

```json
{ "type": "auto", "evaluated_permission": { "type": "deny", "reason_code": "indeterminate" } }
```

This form means the server came to no determination and did not hold the call for approval. An organization that is out of credits or at a spend limit is an example of when it occurs, and the team found that theirs had hit a spend limit.

*Fixes.*

1. The client now branches on `reason_code` and handles the two denials separately.
2. Raw codes no longer reach the screen. A `reason_code` exists for client logic and audit records, not as text for end users, so the app logs it and displays wording of its own.
3. A fallback branch accepts any `reason_code` or `evaluation.type` that the client doesn't recognize, records it, and carries on without failing.